**What to record for a fallback credit comparison**

`anthropic-beta` headers and request bodies are the two things to log, once for the refused request and once for the retry, when debugging fallback credit. This Claude Platform beta redeems a refusal's token on a retry to another model, and the retry is matched against the original request. Compare the logged pairs for real differences. Key order and whitespace don't matter, so they can be ignored. A beta sent on only one of the requests can fail the match with the same message as a body difference.